**Case study: an identity provider that insists on a port (self-hosted Claude Managed Agents)**

An administrator wants developers to log in to a self-hosted Claude Managed Agents server from their terminals with `cma-server-admin login`. In this illustrative case, the organization's OpenID Connect provider requires every redirect URI to include a port.

The administrator begins with the usual registration: a native ("public") application with no client secret and the authorization code grant with PKCE. The normal redirect URI, `http://127.0.0.1/callback`, has no port, so this provider needs an alternative. The administrator registers a fixed-port URI, `http://127.0.0.1:8123/callback`.

Next, two fields go into the provider's issuer entry under `auth.issuers` in the settings file, and the servers are restarted:

```yaml
login_client_id: 0oa1b2c3d4e5f6g7h8i9
login_scopes: [openid, cma-server.access]
```

The choice of redirect URI changes what developers type. A URI other than the normal one comes with a `-listen` flag that each developer adds to the `login` command, and the flag matches the registered URI:

| Registered redirect URI | Flag on `login` |
| --- | --- |
| `http://127.0.0.1:8123/callback` (this provider) | `-listen 127.0.0.1:8123` |
| `http://localhost/callback` (Microsoft Entra ID) | `-listen localhost:0` |

The administrator tells developers to add `-listen 127.0.0.1:8123` when they run `./cma-server-admin login https://cma.example.com`. Had the organization used Microsoft Entra ID, the second row would have applied.

One developer asks whether `login` has flags besides `-listen`. The administrator answers that adding `-h` to the `login` command lists the others.